**How often text follows tool results in Claude Sonnet 5.5 sessions**

Frequency separates the kinds of text that can follow a tool result. Harness-added token countdowns and per-step instructions or context can appear after every single tool call, whereas an occasional one-turn reminder arrives much more rarely. Messages that users send partway through a multistep turn land in the same position. Text there can make Claude Sonnet 5.5 distrust a legitimate message as though it were malicious content from a tool, a reaction called a prompt-injection misread. When one of your own reminders draws it, space the reminders further apart.